After attaching the company's encryption key, the admin of a car-wash chain's booking assistant goes through the Claude Console hoping to switch off everything that stores data outside that key. She can't find a toggle for the option that lets teammates send ratings and comments.

No such toggle exists. With customer-managed encryption keys (CMEK) on Claude Platform, features whose data isn't covered stay available, and their data is encrypted with Anthropic's key. Some of these features can be turned off in **Settings**, but not all of them.

Claude Console feedback has no setting that turns it off. It consists of the ratings and comments that members choose to send with the **Feedback** option. Because sending is each member's choice, the admin can tell the team that anything submitted there is encrypted with Anthropic's key and not the company's.